**Q: My plugin's MCP server needs an API key. I pasted mine into the headers and into a docs example. How am I supposed to handle this for the Claude plugin directory?**

Take the key out of both places. Validation in the developer portal blocks a real credential in any plugin file, and documentation and examples aren't exempt. When the credential sits in an MCP server's headers, the finding is titled **Secret in MCP headers**.

Have the plugin ask the user for the value instead. Add a `userConfig` entry for it in `plugin.json`, the plugin's manifest, and mark that entry `sensitive: true`. Wherever the value is needed, refer to it this way, with `KEY` standing for your entry's key:

```text
${user_config.KEY}
```

Do this for each credential that the plugin needs.